`output-300k-2026-03-24` applies to models from three Claude families. It is a beta header that allows up to 300k output tokens on the Message Batches API. The models that support it are:

- Opus: Claude Opus 5.5, Claude Opus 5, Claude Opus 4.8, Claude Opus 4.7 and Claude Opus 4.6
- Sonnet: Claude Sonnet 5.5, Claude Sonnet 5 and Claude Sonnet 4.6
- Haiku: Claude Haiku 5.5

The higher limit belongs to the Message Batches API, not to the synchronous Messages API.